A developer at an insurance-software firm wrote an alert rule for his Claude audit events. The rule pages the on-call engineer with the message "a person at Anthropic viewed our data" for every event related to Anthropic's handling of content. A new record type arrives, and he needs to know whether that message is accurate for it.

Access Transparency, the Claude Platform capability that records Anthropic personnel's access through the Compliance API, has one event that automated processing can initiate: `cmek_preserve`. It is a preservation record, and it is generated when automated processing initiates content preservation. CMEK stands for customer-managed encryption key. Human views are recorded as `anthropic_access`, which automated processing never generates. His rule should branch on the event type, keeping the human-view message for `anthropic_access` and giving `cmek_preserve` its own wording, since an automated system can be what initiated it.